`tunnel-client`, `mcp-proxy` and `setup` make up a typical install of the Claude Enterprise MCP (Model Context Protocol) tunnel stack. They are, in order, the tunnel client, the proxy and the setup component, and they run as containers from images that Anthropic publishes. An install means a single deployment of the stack, either in a cluster or on a host. Helm handles Kubernetes, and Docker Compose handles a Linux host.